**Q: Some people with accounts in our Microsoft tenant aren't members of our Claude organization. Am I right that blocking Purview labels in Claude would still affect them when they use the Microsoft 365 connector?**

You are right. After an Owner turns on Claude's sensitivity label blocking, it applies to everyone who uses the Microsoft 365 connector with an account from your Microsoft tenant, and Anthropic states that this includes people outside your Claude organization. For them too, Claude won't read files and email with the Microsoft Purview sensitivity labels you blocked, on a best-effort basis. The condition differs in Claude for Word, Excel, PowerPoint, and Outlook, where blocking applies when members sign in with an account in your Claude organization.